# How to set up a bearer token proof of concept for Claude Desktop on 3P with Amazon Bedrock

A bearer token is the simplest way to connect Claude Desktop on 3P to Claude models on Amazon Bedrock. The token is an Amazon Bedrock API key that all users share, so it suits a single-team trial and isn't recommended for broad rollout. The IAM principal behind the key must be allowed `bedrock:CallWithBearerToken`, or requests return an authorization error.

1. On an evaluation device, choose **Developer > Configure Third-Party Inference…** to open the in-app configuration window.
2. Find the **Connection** section and set **Inference provider** to **Bedrock**.
3. In the **Bedrock credentials** card, set **Credential kind** to **Static API key**. The window hides the profile and SSO fields for this choice.
4. Enter an **AWS region**, such as `us-west-2`, and paste the API key into **AWS bearer token**. **Bedrock base URL** and **Bedrock service tier** are optional.
5. Under **Models**, you can add a **Model list** entry with an Amazon Bedrock inference-profile ID, such as `us.anthropic.claude-sonnet-5`. The list is optional with a bearer token, as it is with a credential helper.
6. Click **Export**. The result is a `.mobileconfig` file for macOS or a `.reg` file for Windows, which you deploy with your MDM (mobile device management) tool.

The **AWS bearer token** field corresponds to the configuration key `inferenceBedrockBearerToken`, a string available since version 1.2581.0. Its value is a static, long-lived secret that travels inside the managed profile. For providers that support profile or helper-script credentials, prefer those over the static token.